The Wix connector for Claude lists 12 tools on its Claude marketplace page. In the order shown, they are WixREADME, SearchWixWDSDocumentation, SearchWixRESTDocumentation, SearchWixSDKDocumentation, SearchBuildAppsDocumentation, SearchWixHeadlessDocumentation, ReadFullDocsArticle, ReadFullDocsMethodSchema, CallWixSiteAPI, ListWixSites, ManageWixSite and SupportAndFeedback. The list opens with WixREADME and ends with SupportAndFeedback.